**Where can I see the code Claude wrote for my workflow run in Claude Code?**

Ask Claude for the path. A dynamic workflow is a JavaScript script that coordinates subagents, and Claude Code saves each run's script to a file under your session's directory in `~/.claude/projects/`. Claude is given that path when the run begins, so it can tell you where to look. The exception is a run Claude started from an existing script file's path, where Claude Code doesn't write the script there.

With the file open, you can read how Claude structured the orchestration, diff it against the script from an earlier run, or make edits and ask Claude to relaunch from your edited version.